**Reviewing a colleague's `.env` script for self-hosted Claude Managed Agents. One secret uses `-base64` while the others use `-hex`. Typo?**

No, that matches the Docker Compose setup. The odd one out is `CMA_STORE__CREDENTIALS_ENCRYPTION_KEY`, the key that encrypts the secrets your server stores, and it is generated with `openssl rand -base64 32`. The database password and the server API key (the key your applications send to the server) both come from `openssl rand -hex 32`:

```bash
CMA_PG_PASSWORD=$(openssl rand -hex 32)
CMA_SERVER__API_KEY=$(openssl rand -hex 32)
CMA_STORE__CREDENTIALS_ENCRYPTION_KEY=$(openssl rand -base64 32)
```

While you're reviewing, confirm that the script leaves an existing `.env` alone. A file from an earlier run should be kept, and the creation command skipped.